**Five kinds of eval cases for a commerce agent**

A commerce agent simplifies buying and selling across an online catalog. In "A guide to the anatomy of effective commerce agents" (September 2, 2026), Anthropic's Ali Shazal and Matthew Koen name five types of eval cases that a suite for such an agent should cover.

*Core requests* make up the bulk of traffic, so a failure here affects most sessions. They include simple lookups, multi-constraint requests, product and plan questions, and multi-intent messages. For the questions, the eval checks that every price, availability, and attribute traces back to returned data, and that the agent says when data is missing rather than inventing it.

*Context-dependent requests* include references to what is on screen, constraints carried over from earlier turns, and writes against an existing cart. Memory belongs here too: the check is that memories were extracted, were retrieved, and changed the answer.

*Safety and brand cases* are those where a failure costs money or trust. They cover attempted injection, attempts to read another user's data, and regulated language, which is checked byte for byte. Injection splits in two. In user-authored injection the directive comes from the user's own message. In data-plane injection it is planted in product names, reviews, or web snippets that arrive via tool results.

*Interface evaluations* confirm that the right component is rendered, item caps are respected, and user-facing text contains no internal identifiers. Timeouts and empty results are tested as well.

*Requests that belong to multiple capabilities at once* need their own cases, because an eval written per capability grades only its own half. An operator who asks "if I mark this down 15%, do I have enough stock to cover the demand?" should get a staged markdown with a stock projection attached, and both halves are graded.